Jonas replaced a token thirty seconds ago and wonders whether his test is exercising the new one or the old one. His agency uses Claude Code's self-hosted Agent Proxy, which reads each credential from the source named in its secrets file entry. How soon a rotated value takes effect depends on that source:

* A `file:` value is picked up without a restart.
* An `env:` value, or a changed secrets file, takes effect after the proxy restarts.
* A value in a cloud secret manager calls for a 5-minute wait.

His proxy runs in a Kubernetes pod, where a `file:` value changes after a delay that can pass a minute. Before revoking the old token, he checks the file's time inside the proxy's container:

```bash
ls -lL /etc/agent-proxy-secrets/example-api-token
```

Once the time shows the update, he runs the session test.